**Declaring the MCP Skills extension in `server/discover`**

`server/discover` is where a Model Context Protocol (MCP) server declares Skills support. A server that supports Skills MUST declare two things there: the `resources` capability and the `io.modelcontextprotocol/skills` extension. This example uses protocol revision `2026-07-28` or later and also turns on the optional `directoryRead` setting:

```json
{
  "capabilities": {
    "resources": {},
    "extensions": {
      "io.modelcontextprotocol/skills": {
        "directoryRead": true
      }
    }
  }
}
```